**Q: Every request from our scheduling service to the Claude API carries an identical block of tool definitions, and it's long. Can I stop paying full price for it each time?**

Yes, with prompt caching. It fits your case: a tool list that is large but fixed and repeats across many requests. You cache the tool definitions once, and later requests reuse that cached prefix, which can serve thousands of requests at a lower cost for those tokens.

The saving is on the bill only. The definitions take up the same number of tokens in Claude's context window whether they are cached or not. If you also need more room in the window, look at tool search, which keeps definitions out of context until Claude asks for them.